**Loading tools only when an agent needs them**

An agent does not have to start with every one of its tools already loaded. The Claude Agent SDK can instead look tools up dynamically and bring them in at the point they are needed. The built-in tool responsible for this on-demand discovery is named `ToolSearch`, and it sits alongside file, search, execution, web and orchestration tools in the set shared with Claude Code.